**First time building a two-turn chat in Python with Claude's thinking feature. Could someone show me the shape of the second call?**

The second call looks like the first, with a longer `messages` list. After the first Messages API response, append its full `content` as an assistant message, append the next user message, then call `client.messages.create` again with the same `thinking` setting.

```python
client = anthropic.Anthropic()

messages = [{"role": "user", "content": "Split a $96 bill four ways with a 20% tip."}]

first = client.messages.create(
    model="claude-opus-5-6",
    max_tokens=16000,
    thinking={"type": "adaptive"},
    messages=messages,
)

messages.append({"role": "assistant", "content": first.content})
messages.append({"role": "user", "content": "What if it's five people?"})

second = client.messages.create(
    model="claude-opus-5-6",
    max_tokens=16000,
    thinking={"type": "adaptive"},
    messages=messages,
)

for block in second.content:
    if block.type == "text":
        print(block.text)
```

Appending `first.content` whole carries the thinking blocks along unchanged, which lets Claude Opus 5.6 keep its earlier reasoning.